Campground rangers get weekly occupancy summaries that a Claude agent writes as files. The booking system's first version built each disk path from whatever name came back with the file, and a code reviewer asked who picks that name.

For a file in a Claude Managed Agents session (one run of an agent), `entry.filename()` was chosen by the agent or the uploader. Java code using the Anthropic SDK should therefore save a download under its file ID, in a folder named for the session, and keep the filename for display only.

```java
var outDir = Files.createDirectories(Path.of("session_files", session.id()));
for (var entry : page.autoPager()) {
    if (!entry.downloadable().orElse(false)) continue;
    try (var download = client.files().download(entry.id())) {
        Files.copy(download.body(), outDir.resolve(entry.id()), StandardCopyOption.REPLACE_EXISTING);
    }
    System.out.println(entry.id() + " " + entry.filename());
}
```

The `page` variable comes from `client.beta().files().list(...)` with `.scopeId(session.id())` and the beta `managed-agents-2026-04-01`. Printing the name beside the ID tells rangers which summary is which.